**My older PowerPoint chats with Claude vanished after our connection changed. Will they wait there indefinitely until I switch back?**

Don't count on it. Each Office app keeps 50 conversations in the Claude add-in, and conversations hidden by a connection change still occupy places among those 50. As you save new ones, the oldest are deleted, including ones you can't currently see.

This holds however the conversations became hidden: signing in with a different gateway URL, Foundry resource, Google Cloud project or AWS account, IT adding or removing a gateway in front of Foundry or Vertex AI, or a bootstrap endpoint delivering a new LLM gateway URL.